**I automate Claude Code with scheduled tasks and headless runs. What did 2.1.110 change that affects me?**

Three changes in Claude Code 2.1.110 are relevant:

- **Scheduled tasks:** `--resume` and `--continue` began resurrecting scheduled tasks, provided they had not expired.
- **Bash timeouts:** the Bash tool began enforcing the documented maximum timeout instead of accepting arbitrarily large values.
- **Tracing:** SDK and headless sessions began reading `TRACEPARENT` and `TRACESTATE` from the environment for distributed trace linking.